**Is there anything in the Claude marketplace for people who run campaigns in Google DV360?**

Yes. The Claude marketplace lists a plugin named Display & Video 360 Skills - Automations.app. Its listing describes it as 12 AI agent skills for Google Display & Video 360, which is usually shortened to DV360. The areas it says those skills cover are programmatic campaign planning, PMP deals, pacing, creative, Floodlight, reporting and experiments. Each skill has its own name, and the ones shown under the plugin's contents include `dv360-account-access`, `dv360-attribution-reconciliation`, `dv360-brand-suitability`, `dv360-budget-pacing`, `dv360-campaign-planning` and `dv360-creative-qa`. The listing page carries an "Add to Claude" link.